Hana, a data engineer, wants sandboxed jobs on her Windows workstation to reach one local cache server. She also keeps a port forwarder running that tunnels traffic to a remote machine, and she wonders whether opening local connections exposes that too.

It does. When loopback is open in Anthropic Sandbox Runtime (srt) on Windows (alpha support, enabled with `network.allowLocalBinding` and an install made with `--allow-loopback`), sandboxed commands can reach any service listening on `127.0.0.0/8` or `::1`, over TCP and UDP, on every port except port `1`. It makes no difference who started the service or when it started. That includes a local proxy or forwarder that carries traffic off the machine, and the domain allowlist, srt's list of permitted hosts, does not cover that path. Hana's forwarder would become reachable along with the cache server.